**There are two keys in our secrets store, one beginning `sk-ant-api01-` and one beginning `sk-ant-admin01-`. Which do I use for the Compliance API Activity Feed?**

Either kind can work. Compliance Access Keys begin with `sk-ant-api01-`, Admin API keys begin with `sk-ant-admin01-`, and both types are able to call the Activity Feed at `GET /v1/compliance/activities`. What the call requires is a scope: the key must carry `read:compliance_activities`, whichever type it is. So confirm that your first key is a Compliance Access Key holding that scope, or that your Admin API key holds it. Each key type has its own conditions for carrying the scope, which are part of setting up the Compliance API.